**The customer's profile ID and `metadata.user_id` together in one request (Linked billing beta, Python SDK)**

`user_profile_id` names the customer's organization-level profile, not a person's, whenever the customer pays for a Claude API request under Linked billing (beta, Claude Platform). To tell Anthropic which person sent the request, add `metadata.user_id`. Its value must be an opaque ID; a name, email address or phone number is never allowed there.

```python
message = client.beta.messages.create(
    model="claude-opus-5-6",
    max_tokens=1024,
    messages=[{"role": "user", "content": "Hello, Claude"}],
    betas=["user-profiles-billing-2026-10-01"],
    user_profile_id="uprof_01HV9Z",  # the customer's profile
    billing_policy={"type": "billing_policy", "bill_to": "user_profile"},
    metadata={"user_id": "person-8c41e7"},  # opaque ID
)
```